Instructions for Claude Code in a GitHub Actions workflow can be kept in a file or written inline in the step. The file route uses the `prompt_file` input with a path, and the inline route uses `prompt`. Choosing one of them is mandatory and supplying both is not allowed in the Claude Code Base Action, `anthropics/claude-code-base-action`.

```yaml
- name: Run Claude Code with prompt file
  uses: anthropics/claude-code-base-action@beta
  with:
    prompt_file: "/path/to/prompt.txt"
    claude_args: '--allowedTools "Bash(git:*),Read,Glob,Grep"'
    anthropic_api_key: ${{ secrets.ANTHROPIC_API_KEY }}
```